The `limit` parameter of `/v1/organizations/analytics/usage` and `/v1/organizations/analytics/cost`, Claude Platform's beta Usage and Cost Analytics endpoints, is measured in rows. Leave it out and the value is 20; the highest allowed is 1,000. There is one exception to the counting. Splitting the `/cost` results by `cost_type` or `token_type` adds extra rows, and those additional rows are not charged against `limit`.